# Choosing how to load a Claude Code plugin without a marketplace

A Claude Code plugin is a directory of skills, agents, hooks and MCP servers that Claude Code loads as one unit, named by a manifest at `.claude-plugin/plugin.json`. While you write one, you don't need to publish it. The right loading route depends on how long the plugin should stay loaded and who needs it.

**One session, and you type the launch command.** Start Claude Code with `--plugin-dir` and the plugin's path.

**One session, but the flag can't be added.** Put the absolute paths of the plugins in the `CLAUDE_CODE_PLUGIN_DIRS` environment variable, available from Claude Code v2.1.280. Each path gets the same treatment as a `--plugin-dir` path, and the variable adds to whatever the flag supplies. Project settings and local settings can't set the variable. Managed settings can switch off both the variable and the flag.

**Every session, for you alone.** Any folder in `~/.claude/skills/` that holds a `.claude-plugin/plugin.json` is a skills-directory plugin, which Claude Code loads at session start without a flag or an installation. The exception is an administrator who has blocked skills-directory plugins. To generate such a folder, run this in your shell:

```bash
claude plugin init my-tool
```

The result is `~/.claude/skills/my-tool/`, with a manifest and a root `SKILL.md`. It auto-loads in the next session as `my-tool@skills-dir`, and `/reload-plugins` loads it right away.

**Everyone who works in one repository.** The directory that `claude plugin init` writes to is personal: all your projects on the machine share it, and teammates don't get it. Build the same layout by hand at `<project>/.claude/skills/<name>/`, manifest included. Claude Code loads plugins shared through a repository only under certain conditions, so confirm that yours loads before relying on it.